**Same private address, two different errors**

*Pointing Inference hooks at an internal IP gave one error. I swapped in a hostname that resolves to that IP and got another. Why?*

Inference hooks (Claude Enterprise) distinguish what's written in the URL from what DNS returns. If the URL's host is itself a private or internal IP address, an IPv6 address, or `localhost`, **Recent errors** shows `DlpWebhookDisallowedAddressError`. Outside shadow mode, that one counts toward the circuit breaker, which stops enforcement after sustained failures. When the host is a name that resolves to such an address, the failure appears as `DlpWebhookTransportError`, which doesn't count.

Neither setup works. Your AI security server, the endpoint that returns verdicts, needs an `https://` URL on port 443 on a publicly routable host.